**Q: When our back end bills a customer for Claude usage, which account is it acting as? I'd guessed it would be one of our engineers' logins.**

It acts as a service account, with no engineer's login in that role. Claude Platform OAuth, a beta service, defines a service account as a non-human account in your Claude organization, which is your company's organization account with Anthropic. The particular one involved in billing is your app's operator service account: it's the account your back end authenticates as to bill a customer. Requests that bill a customer go to the Claude API at `https://api.anthropic.com`.